When a resource's contents are binary data, such as a PNG file, version 2026-07-28 of the Model Context Protocol (MCP) schema represents them as a base64 string in a field called `blob`, next to the resource's `uri`. Both are mandatory. A known MIME type can go in `mimeType`, and `_meta` can be attached, but neither is needed. This shape is named `BlobResourceContents`.

```json
{
  "uri": "file:///example.png",
  "mimeType": "image/png",
  "blob": "iVBORw0KGgoAAAANSUhEUgAAAAEAAAABCAYAAAAfFcSJAAAADUlEQVR42mNk+M9QDwADhgGAWjR9awAAAABJRU5ErkJggg=="
}
```